**Lecture notes: request scope versus turn scope in Resumable Messages**

Resumable Messages (beta, Claude Platform) lets one turn span several requests: the turn pauses, and a resuming request continues it. Cost control depends on knowing which of the two units each setting governs.

*The billed unit is the request.* Each request of the turn that the API serves is charged, and that includes retries.

*Three familiar limits stop at the request boundary.* These are `max_tokens`, `server_timeout_minutes`, and the `max_uses` of a server tool. None of them caps the turn.

*The turn limit depends on who resumes.* When the SDK resumes automatically, set the SDK's limit on resuming requests. When your code resumes every pause, accumulate `usage` yourself. This plain Python helper shows the bookkeeping:

```python
class TurnMeter:
    def __init__(self, token_limit):
        self.token_limit = token_limit
        self.spent = 0

    def record(self, usage):
        self.spent += usage["input_tokens"] + usage["output_tokens"]

    def may_resume(self):
        return self.spent < self.token_limit
```

Call `record` for every response and check `may_resume` before sending the next request. The helper tracks only two fields. An application that uses prompt caching also has cache writes and cache reads to account for.

*One tempting shortcut has a side effect.* You might lower `max_tokens` on each resuming request to match the remaining allowance. On Claude Models on Google Cloud (Google managed), changing that value can cause another cache write, as can the order of a request's JSON fields. The same setting is spelled `maxTokens` in the PHP SDK, `.maxTokens()` in the Java SDK, and `MaxTokens` in the C# and Go SDKs.